**How a merge is measured**

To learn whether a merged agent performs as well as the two subagents it replaced, the new version is scored on the eval as the next variant and set against the most recent variant that was kept. A short record goes into the variant directory, opening with a one-sentence statement of the change and continuing with the reasons; that file is `change.md`. Step 2 of Anthropic's single-agent-loop-kit then runs its comparison script, `compare.py`:

```bash
python3 <skill folder>/scripts/compare.py .claude/hillclimb/<flow> <last kept variant> <this variant>
```